**Annotations on what a tool sends back**

*New to MCP here. I've seen hints such as `readOnlyHint` on tools. Are there plans to annotate a tool's responses too?*

It's undecided. "Should tool *response* annotations be added to the protocol?" is one of the open questions in the charter of the MCP Tool Annotations Interest Group, the community group that studies how annotations help make agentic systems safe and usable across the Model Context Protocol ecosystem.

Exploring tool response annotations is explicitly within the group's scope, as part of its look at the future of the annotation model. Keep in mind that the group produces problem statements and recommendations for Working Groups or SEP authors. It can't change the specification itself, because that happens through the SEP process.